To keep trace data small, the builder of a pottery-studio booking agent starts writing a filter that strips chat text before export. On the first test, the filter finds no chat text to remove.

That is the default behavior of Claude API OpenTelemetry tracing. The content mode decides whether spans, the individual steps in a trace, carry model prompts and responses, and it starts as Metadata only (`metadata_only` in the Anthropic SDK). He can delete the filter and leave the mode unchanged.

Metadata only still exports identifiers, timing, status, and token counts. It also exports text that he chose himself, such as his agents' and tools' names and descriptions and his MCP servers' names. Each destination and each SDK client holds its own content mode, so the default applies to any where he hasn't selected Full content.